Halfway through a train ride with no browser handy, a developer working on a legal-template marketplace needs to upload a PDF from a script and can't recall the command or what its options are called.

The `ant` CLI for the Claude API carries this information locally. Running `ant --help` prints the list of API resources that the CLI exposes. Appending `--help` to any subcommand shows that subcommand's flags and parameters.

```bash
ant --help
ant files upload --help
```

The first line helps find the resource. The second describes one command in the `resource action` pattern, here the `files` resource with the `upload` action. Its `--file` flag takes a bare path:

```bash
ant files upload --file ./report.pdf
```

Resources in beta, including agents, sessions, deployments and environments, are named with the `beta:` prefix, as in `ant beta:agents create --help`.